**Why Inference hooks header values vanish after a server move**

Credentials meant for one server should never be sent on to a different address. For that reason, a Claude Enterprise organization that points Inference hooks at another AI security server address loses every stored value of its custom request headers, which are the static headers that let the server authenticate the caller. Each value has to be typed in again. The trigger for this reset is an edit to the **Endpoint URL**.